Someone who wants to find or send an email, handle calendar events, work on a document, or save a file without leaving a Claude chat can do so by connecting a Google account. All users of Claude and Claude Desktop have this option, although members of a Team or Enterprise organization cannot authenticate until an Owner or Primary Owner has enabled it for the organization. The feature is the set of Google Workspace connectors: Gmail, Google Calendar, and Google Drive.